The Claude 5.5 family of Anthropic models began with an Opus model. The first release to carry the 5.5 family number was Claude Opus 5.5, which has a 1M token context window by default, up to 128K output tokens, and adaptive thinking that is always on. Anyone asking which model opened the Claude 5.5 generation is therefore asking about Claude Opus 5.5.